**The Managed Agents API as conversation store**

In the Chat SDK × Claude Managed Agents quickstart (anthropics/claude-quickstarts), the Managed Agents API serves as the entire conversation store. The sidebar comes from a session listing that filters on the server and leaves out archived sessions by default:

```
sessions.list({ agent_id })
```

Opening an old chat reads the session's event log:

```
sessions.events.list()
```

In `src/sessions.ts`, the `user.message` and `agent.message` events from that log turn back into chat bubbles. The session also holds all research context server-side, which is why follow-up questions in a replayed chat work.